The PCB Checker for KiCad plugin, listed in the Claude marketplace on claude.com, includes two components. The first is Pagespool for KiCad, which connects to `api.pagespool.com`. The second is `kicad-checks`. Both appear under the heading "What's included" on the listing for the plugin, which checks a KiCad PCB or schematic before the board is ordered.